`streamIdleTimeout` is a request option in the Anthropic PHP SDK that sets, in seconds, how long a started stream from the Claude API can go without data before it fails. The default is 5 minutes. It is set the same way as `timeout`, through `RequestOptions::with(...)` on the client or on one request. This example gives all requests a 60-second limit:

```php
use Anthropic\RequestOptions;

$client = new Client(requestOptions: RequestOptions::with(streamIdleTimeout: 60));
```